An organization on a Claude Team plan that wants cheaper extra usage can have an Owner or Primary Owner prepay for usage credits at a discount. The amount that can be bought this way is capped at $3000 in value each month, and standard rates apply to usage past that cap. The $3000 figure is the Team plan's monthly limit for usage bundles, higher than the $2000 allowed on Pro, Max, and Ultra.